**Is there a record of exactly which version of the HIPAA artifacts terms our organization's owner agreed to?**

Yes. Anthropic's Compliance API activity feed (`GET /v1/compliance/activities`) has an activity called `org_hipaa_artifacts_terms_accepted`. It records that an owner of the organization accepted the terms for using artifacts with the HIPAA configuration enabled.

Two string fields identify what was accepted. `terms_version_label` is the version label of the terms, for example "2026-10-02". `terms_content_hash` is the SHA-256 digest of the accepted terms, written in hex. To retrieve only these acceptances, filter by type:

```
GET /v1/compliance/activities?activity_types[]=org_hipaa_artifacts_terms_accepted
```